A pet supply retailer who sells online wants to know which bags of food will run out first and what it would cost to cover the next two months. Step 1 of the `restock` skill in Anthropic's Small Business plugin answers this by invoking a second skill, `inventory-planner`. It takes sales history and stock on hand from Shopify, Square or NetSuite, or from an uploaded CSV of both. It returns 7-day and 28-day velocity (rate of sale) per item, conservative stockout dates, a sized 60-day reorder with dollar costs, and a separate list of slow movers. All of the math belongs to `inventory-planner`: the two velocity windows, the distortion handling, the lead-time comparison and the seasonality rule. The `restock` skill tells Claude not to redo any of it.